**Seeing which RBAC Roles an organization has in the Claude API**

To find out which RBAC Roles exist in an organization, a developer using the Claude API sends a `GET` request to the roles path under `/v1/organizations`:

```
GET /v1/organizations/rbac_roles
```

No path parameter needs to be filled in for this call. The Claude API's RBAC Roles reference names the operation List RBAC Roles.